**Got `access_transparency_required` when creating a workspace via the Claude API. Can I switch it on from the same call?**

No. The Create Workspace endpoint (`POST /v1/organizations/workspaces`) returns this code, with HTTP status 400, in exactly that situation: your request needs Access Transparency, Access Transparency is off, and the request can't turn it on. For the next step, read the error's `message`, which says what to do. If your client logs only the status, change it to log the message too. To detect this case in code, compare `error.details.error_code` in the response body with `access_transparency_required`, since other Create Workspace errors also use status 400.